**The portal put a business check in front of our state agency. Should I fill it in as best I can and sort out problems later?**

Hold off on starting it. When Anthropic's Verification Portal asks a government agency for a business check during an application for Enterprise Frontier Safeguards (EFS, in beta), the first move is to ask your Anthropic account team or contact Anthropic support at https://support.claude.com/en/articles/9015913-how-to-get-support. That conversation comes before you begin the check, not partway through it. Public bodies already give different details from companies in this application, such as a government web page that names them, and each government agency applies separately.